The `exchange` group under `inference.credentials` describes the request in which a self-hosted Claude Managed Agents server, using the `oauth_exchange` supplier for a model gateway, swaps a signed assertion for an OAuth token. The group is optional, but an exchange requires `token_url` and `grant_type`. `encoding` defaults to `form`, and `multipart` is the alternative. `scope` is optional and separates scopes with spaces.

```yaml
inference:
  credentials:
    exchange:
      token_url: "https://idp.example.com/oauth/token"
      grant_type: "urn:ietf:params:oauth:grant-type:jwt-bearer"
      scope: "gateway.read gateway.invoke"
      encoding: multipart
```